**`read:compliance_org_data` and `read:compliance_activities`: one scope per source**

`read:compliance_org_data` lets a Compliance Access Key call the Security posture endpoint, and `read:compliance_activities` lets it read the Activity Feed. The daily Security posture check compares stored attestation activities with current results, so it reads both Compliance API sources and needs both permissions. `read:org_audit` is an alternative that serves for the two together. Whichever scopes you choose, the key must cover the organization being checked.